A Pro, Max, or Ultra subscriber who removes the Claude app from an Android device still has a subscription afterward, because removing the app and ending the plan are two different actions. Selecting "Uninstall" under "App Info" handles only the first. To end the paid plan, the subscriber follows the separate cancellation instructions for Claude for Android.